chatbot-nodejs-quickstart, Zoom's Team Chat tutorial sample, is an Express app started from `server.js`, with EJS templates in `views/` and an `.env.example` file for environment variables. Route handlers live in `routes/` and helpers in `utils/`. The Zoom plugin's samples reference shows the layout as follows:

```
chatbot-nodejs-quickstart/
├── routes/
│   ├── zoom-webhookHandler.js     # Webhook event handling
│   └── oauth-routes.js             # OAuth flow
├── utils/
│   ├── zoom-api.js                 # API helper functions
│   ├── zoom-chatbot-auth.js        # Token generation
│   └── validation.js               # Webhook signature verification
├── views/                          # EJS templates
├── server.js                       # Express app
└── .env.example                    # Environment variables
```